# Troubleshooting: missing images and 400 errors with the MCP connector

This entry covers the MCP connector (beta) in the Claude Messages API, which calls tools on remote Model Context Protocol servers and returns their output in `mcp_tool_result` blocks.

## Symptom: text appears where an image should be

The API left the image out. You and Claude both receive a `text` block in its place, and the response carries on. That block says an image was left out, but its wording can change, so detect the case by checking each block's `type`.

Rule out the certain causes first. The image is always dropped when:

* `mcp-client-2026-11-21` is missing from the request's beta headers.
* The tool reported an error.
* The model is Claude Mythos Preview, or a Claude 4.7 or earlier model.
* The request goes to a Microsoft Foundry deployment hosted on Azure.

Next come possible causes, which include:

* An animated or very small image, or a format outside JPEG, PNG, GIF, and WebP.
* Images that are too large or too numerous.
* A fallback model took over before the tool returned the image.
* Tool result clearing is turned on for the request.
* One of the request's tools or MCP servers is recognized by the API as a health or finance service.
* Customer-managed encryption keys, Access Transparency, or zero data retention is in use for the organization or workspace.

## Symptom: the follow-up turn returns a 400 error

Compare the beta header across turns. Once an `mcp_tool_result` block in the request holds an image, any `mcp-client` header other than `mcp-client-2026-11-21` produces a 400 error. Return the assistant message unchanged, and keep `mcp-client-2026-11-21` on each later request.